The Claude API's error message for a thinking block bound to a different conversation opens with the position of the first block that failed, written as `messages.{i}.content.{j}`. The rest reports an invalid `signature` and names two ways forward, removing the block or changing a `thinking.block_binding` setting:

```text
messages.{i}.content.{j}: Invalid `signature` in `thinking` block. The block is bound to a different conversation. Remove the block, or set `thinking.block_binding.prefix_mismatch_behavior` to "drop_block".
```

The message arrives in a 400 `invalid_request_error`.